**Is the Zoom Events endpoint list in the Zoom plugin hand-written, or does it come from Zoom?**

It is derived from Zoom's own specification. The partner-built Zoom plugin in Anthropic's knowledge-work-plugins GitHub repository contains a reference file, `skills/rest-api/references/events.md`, that serves as an endpoint inventory for the Zoom Events API. That inventory mirrors the official Zoom API Hub OpenAPI document for the Events product area, which is published at this address:

```
https://developers.zoom.us/api-hub/events/methods/endpoints.json
```

The HTTP methods and paths in the file are generated from the `paths` object of that OpenAPI document. The file names this JSON address as its canonical source.